A query sent a few seconds after an event may come back without it, even though the event will be recorded. On Claude Platform, the Compliance API needs up to 1 minute before an activity is queryable through `/v1/compliance/activities`, and Security posture activities can take more time than that. The 1-minute figure is the Activity Feed's documented indexing lag, and it constrains a client whether it polls time windows or follows a saved cursor.